Anthropic's April 2026 article on agent harness design noted that long-running agents can exceed the limit of a single context window. It questioned a common assumption, that memory systems should rely on retrieval infrastructure around the model. Much of Anthropic's work, the article said, had focused on giving Claude simple ways to choose for itself what content to persist. Its examples were compaction, in which Claude summarizes its past context, and a memory folder, where Claude writes context to files and reads them later.